# Retrospective: a self-built EFS bucket that failed twice, then passed

This illustrative retrospective follows a team that scripted customer-owned storage on Amazon S3 for Enterprise Frontier Safeguards (EFS), which is in beta on Claude Platform.

**Starting point.** The team registered its bucket through the Admin API and found that the setup file still comes from the Claude Console. An Organization Admin opened the Data retention page, selected **Organization**, clicked **Finish setup** beside the bucket, and stopped at **Create in AWS**. The team chose to build the resources itself, which is allowed only if they match the file.

**First failure.** The bucket's default encryption named the KMS key by its bare key ID, and the Console's **Test setup** check failed. An alias name or alias ARN would have failed too, because only the key ARN is accepted.

**Second failure.** One lifecycle rule required by the CloudFormation template had been dropped. The team restored it and confirmed that no extra rule expired objects, which is also a cause of failure.

**The pass, and what it left open.** The third run succeeded, but an engineer still compared the setup with the template. The key policy let the account administer the key, yet it lacked the permission for Amazon S3 to call `kms:GenerateDataKey` for the account and bucket. S3 Inventory needs that permission to deliver its daily reports, and the test doesn't inspect the key policy.

**Action items.** The team added a manual comparison for the S3 Inventory configurations, which **Test setup** skips, and for the bucket policy, where it checks only the two statements that refuse other setups' roles.